**Minutes: architecture meeting on adopting progress updates for the Claude coding agent**

**Item 1: evidence for the reminder.** Priya presented the proposal to count tool-calling steps with no visible output and then ask Claude for an update. She cited Anthropic's test on Claude Opus 5.5, in which the reminder cut the share of coding tasks with a long silent stretch roughly in half while cost did not change measurably. Tomas noted that the figure was obtained on that one model.

**Item 2: required setting.** The group reviewed the `thinking` parameter. The agent must send:

```python
thinking={"type": "adaptive", "display": "updates"}
```

Under `"updates"`, a `thinking` block with text in it is a progress update that can be shown to the user, and such a step is not silent. Under `"omitted"`, all of those blocks are empty, which would distort the count of silent steps. *Decision:* use `"updates"`.

**Item 3: model choice.** The feature is in beta behind the header `thinking-display-updates-2026-08-18`. Nine models are supported: `claude-opus-5-6`, `claude-opus-5-5`, `claude-sonnet-5-6`, `claude-sonnet-5-5`, `claude-mythos-5-2`, `claude-mythos-5-1`, `claude-fable-5-2`, `claude-fable-5-1` and `claude-fable-5`. *Decision:* any future model change must stay within that list.

**Item 4: data retention status.** Recorded for completeness: the feature is eligible for zero data retention (ZDR), and Covered Models are subject to restrictions.

**Actions.** Priya will add the `display` setting and the beta header to the agent's requests. Tomas will add a startup check that compares the configured model with the nine supported names.